**The `disabled` key in `ThinkingTypes`**

`disabled` is a key of the Claude Models API's `ThinkingTypes` object, and it reports whether a model accepts thinking type 'disabled', meaning thinking turned off. The key is false exactly when a request that sends that type gets a 400 from the model. On a model that does not support thinking, it is true. A request that sends 'disabled' can still be rejected for another reason, such as an effort level the model does not allow with thinking off.

```
disabled: CapabilitySupport
```